**Full paths for tools in a macOS or Linux status line script**

Calling every tool by its full path is the remedy when a status line script can't find one of its commands. This applies to Claude Desktop on third-party (3P) on macOS and Linux, where the script prints the text shown above the message box and a missing command leaves that line hidden. The sign of this problem is an `ended with exit code` entry for `sessionStatusLine` in `main.log` that reports code 127.